To avoid maintaining a calendar, a developer at a golf-course management company proposes a simple rule: do nothing about Claude's link to the tee-time server until the admin screen shows an expiry banner.

That rule would miss outages. The page of a Claude Enterprise MCP tunnel warns 30 days before the last valid connect token or certificate authority (CA) expires, and the warning has three gaps:

* The server certificate is never covered.
* If another install of the tunnel stack holds a token or CA that lasts longer, the page stays silent about the one expiring sooner.
* With the **Your own CA** certificate option, the CA must be replaced more than 90 days before it expires, so 30 days' notice comes too late.

Requests fail when any of the three credentials expires. The developer needs a reminder for each connect token, server certificate and CA, with the banner as a backstop.